**A friend told me Function is just a handful of lab tests once a year, maybe a dozen or so. I saw it on the Claude marketplace and wondered whether that's accurate.**

That figure is far lower than the one Function Health gives. According to Function Health's listing on the Claude marketplace, Function includes 160+ lab tests per year. The listing names three purposes for those tests: to monitor 1,000+ diseases, to help uncover possible causes of unexplained symptoms, and to create "a roadmap for feeling your best." These numbers and aims are the listing's own claims. The wording on symptoms is also hedged, since it says the tests "help uncover possible causes" and does not promise to find one.